`inferenceGatewayOidcAuthFlow` and `inferenceVertexWorkforceAuthFlow` are configuration keys that Claude Desktop v1.25927.0 (2026-08-04) added for third-party (3P) deployments. They choose where identity-provider sign-in runs, the first for gateway credentials and the second for Vertex workforce-identity credentials. The default is the system browser. The alternative is the operating system's Microsoft account broker on Windows and macOS, which lets sign-in satisfy Conditional Access policies that require a managed device.